To log which credential a delete request removed from a Claude Tag Bundle, take the ID from the response. In the Claude Tag API, a beta available to Claude Enterprise organizations only, that ID comes back as `BundleCredentialID` in the C# and Go SDKs, `bundleCredentialID` in PHP, and `bundleCredentialId` in Java. The underlying field is `bundle_credential_id`, which Python code accesses as `deleted.bundle_credential_id` when `deleted` is the delete response.